**Our product manager wants an architecture diagram for our Claude support chatbot by Friday, but nobody agrees on what the bot actually needs. Where do we begin?**

Begin with the conversation rather than the architecture. Anthropic's customer support agent guide recommends outlining an ideal customer interaction first, one that defines how and when you expect customers to interact with Claude. That outline helps you determine the technical requirements of the solution.

The guide's car insurance example shows how this works. Its outline has a customer asking about electric vehicle coverage, which means Claude needs that information in its context. Later the customer expresses interest in a quote, which calls for a quote generation API that Claude can request as a tool.